**Worked example: a vendor question that should not get a template**

An in-house lawyer uses the legal-response skill from the Legal Productivity Plugin in Anthropic's anthropics/knowledge-work-plugins repository. The skill generates replies to common legal inquiries from configured templates and has built-in escalation checks for cases where a templated reply is the wrong tool. A vendor has written with a question about a contract and has added that it may terminate the agreement. The lawyer types:

```
/legal-response vendor
```

For vendor questions, the skill names five conditions that call for escalation: a dispute or potential breach; a vendor threatening litigation or termination; a question about regulatory compliance rather than just contract terms; a response that could create a binding commitment or waiver; and a response that could affect an ongoing negotiation. The threat to terminate matches the second condition.

The skill's instructions to Claude then have five parts. Claude is to stop and produce no templated response. It is to alert the lawyer that a trigger has been detected, and to explain that the trigger is the termination threat and why that matters. It is to recommend an escalation path, which could be senior counsel, outside counsel or a specific team member. Finally, it is to offer a draft rather than a final response, clearly marked:

```
DRAFT - FOR COUNSEL REVIEW ONLY
```

Had the vendor's question matched no trigger, a templated reply would still not be ready to send unread. The skill says that it assists with legal workflows but does not provide legal advice, and that qualified legal professionals should review generated responses before sending, especially regulated communications.